**A 429 on a large transcript that isn't a rate limit**

While paging through a very large transcript of a session run on a user's machine, a Claude Enterprise client may receive a 429 even though its organization has not exceeded any rate limit. The right response is to pause for the seconds in `retry-after` and repeat the identical call, including its `page` cursor when it had one. This contrasts with the 400 that says a page is too large to read, which is not to be resent. The Compliance API local session messages endpoint identifies the retryable case by setting `error.details.error_code` to `transcript_read_server_busy`.